**Wrote a Claude Code mod with theme sound and I hear silence. How do I actually switch it on?**

Save the mod's directory under `~/.claude/skills/` so that it loads when a session starts. In the Claude Desktop app's Code tab, send a first message to start a local session. Then find the speaker button in the session's title bar. If it's crossed out, select it. The icon turns blue when sound is on.

The menu beside the speaker button changes the volume or turns off the background noise.

If no speaker button appears, check that the Code tab runs Claude Code v2.1.329 or later, that the mod loaded, and what other `$.theme` calls run in the session. The terminal, the VS Code extension, and the mobile app play no theme sound.